Claude Code was among the most-used AI tools on PayPal's technology team, as reported in the PayPal customer case study on claude.com. The statement concerns the technology team in particular, one of three areas, alongside product and sales, in which the study said PayPal employees used Claude.